`name` in a `configs` entry identifies which tool receives a permission override in Claude Managed Agents (beta). The entry's `permission_policy` replaces the toolset default for that tool only. Both the agent toolset and MCP toolsets support these entries. For `agent_toolset_20260401`, `name` is one of its available tools, such as `bash`; for an `mcp_toolset`, it is the tool name reported by the MCP server.

```python
{
    "type": "agent_toolset_20260401",
    "default_config": {"permission_policy": {"type": "always_allow"}},
    "configs": [{"name": "bash", "permission_policy": {"type": "always_ask"}}],
}
```